Someone tuning how persistently a Zoom bot retries can work within four bands: 1s-5s for the first delay before reconnecting, 2-5 tries at reconnecting, 30s-5min between attempts to join, and 3-10 attempts to join. Those are the "Recommended Ranges" given for `reconnect_base_delay_ms`, `reconnect_max_attempts`, `join_retry_interval_ms` and `join_retry_attempts` in the Meeting SDK Bot (Linux) guide, which ships with the partner-built Zoom plugin for Claude in anthropics/knowledge-work-plugins.